**Where to catch errors in a sneaker release calendar**

A sneaker release calendar lets staff add retailer sites for its agent to read. The code handles errors only around agent creation, and a crash appears later when someone edits the list.

Claude Managed Agents (beta header `managed-agents-2026-04-01`) validates the settings of the `web_search` and `web_fetch` tools on four kinds of request: agent create, agent update, and session create or session update when the session supplies `tools`. Each of those calls needs error handling.

A local format check cannot replace that handling. On the same requests, the API rejects a domain in `allowed_domains` that Anthropic's crawler is not allowed to access, even when the hostname is written correctly. Such a retailer has to come off the list.

One more check happens when a session first initializes the tool. If an accepted setting is no longer valid by then, the session emits a `session.error` event and returns to `idle` without retrying.